# Design note: one repository, three places to run Claude Code

**Context.** A team keeps a Bitbucket repository with plugins and uses it from cloud sessions, from headless runs and through self-hosted runners. Claude Code 2.1.335 (December 3, 2026) affected each of the three.

**Cloud sessions.** The release added loading of the plugins and mods found in a repository's `.claude/skills`. Decision: no hook path may contain a `../` that leaves its plugin's folder. Such a hook fails in a cloud session and can block shell commands.

**Headless runs.** These are runs started with `-p` or through the Agent SDK. After 2.1.335, a plugin fetched during the first start may not load until a later start or an SDK reload. Decision: work that depends on a newly fetched plugin is scheduled after one of those two events.

**Self-hosted runners.** Claude Code began to regard ssh.bitbucket.org as Bitbucket Cloud. Sessions give bitbucket.org as their source, `--teleport` matches them, and OpenTelemetry repository attributes report bitbucket.org. The runner flag below was widened to cover bitbucket.org sources too:

```
--git-ssh-rewrite ssh.bitbucket.org
```

Two decisions follow. The key behind that rewrite must have access to those repositories. Runners are also updated before users' CLIs, because a runner whose `--git-ssh-rewrite` lists only `ssh.bitbucket.org` or `altssh.bitbucket.org` otherwise clones over https.